`VideoGrid` is the React parent component in the Zoom plugin for Claude's video-rendering guide for the Zoom Video SDK for Web. It seeds its participant list with users whose video is on, then subscribes to `peer-video-state-change`. For a `'Start'` action it fetches the user with `client.getUser(payload.userId)` and adds that user unless already listed; for any other action it removes the user. Its effect cleanup unsubscribes with `client.off`.

```typescript
setParticipants(client.getAllUser().filter(p => p.bVideoOn));

client.on('peer-video-state-change', handleVideoChange);

return () => {
  client.off('peer-video-state-change', handleVideoChange);
};
```